A news-monitoring service is tightening outbound traffic for its research agent. A developer drafts a list of allowed hosts that contains only the company's feed server and asks whether anything is missing. The agent runs on Claude Managed Agents (beta) through the `cma-sandboxes` Helm chart on GKE with Dataplane V2, with `egress.mode` set to `fqdnGke`. In that mode, each session's sandbox pod can connect only to port 443 on the hosts in `egress.fqdnGke.hosts`.

The draft needs two checks. First, `api.anthropic.com` has to stay in the list. The one exception is a setup in which sandboxes call the Claude API through a proxy. Second, every host that the agent's commands contact needs an entry, including any site that the agent fetches with `curl`.

```yaml
egress:
  mode: fqdnGke
  fqdnGke:
    hosts:
      - api.anthropic.com
      - feeds.example.com
      - archive.example.com
```